**The `tau2 run` workshop command**

`tau2 run` belongs to the `tau2` CLI of τ-bench, Sierra's benchmark for agentic tool use. The τ-bench setup guide for Anthropic's "Picking the Right Model" workshop gives the form below as the workshop run, the command that the sweep across models and inference parameters wraps. It selects the airline domain, 20 tasks and one trial. `<MODEL_UNDER_TEST>` is a placeholder for the agent's model, and `anthropic/claude-haiku-4-5` plays the simulated user.

```bash
tau2 run \
  --domain airline \
  --agent-llm anthropic/<MODEL_UNDER_TEST> \
  --user-llm anthropic/claude-haiku-4-5 \
  --num-tasks 20 \
  --num-trials 1
```